Searching through Google Cloud settings, a PHP developer for a bicycle-rental booking site cannot find the last value that her Claude setup asks for. She has the project ID, and a colleague sent her a string that might be the missing piece.

Her site uses Claude Models on Google Cloud (Anthropic managed), the Claude API that Anthropic operates and Google Cloud Marketplace bills, through the beta PHP client `Anthropic\GoogleCloud\Client`. The missing value is the workspace ID. A valid one begins with `wrkspc_`, which gives her a quick check on the colleague's string. The place to look it up is the Claude Console, under Settings > Workspaces. If she has no Console access, she has to ask a person who does. Once she has it, the ID goes into the environment:

```bash
export ANTHROPIC_GOOGLE_CLOUD_WORKSPACE_ID="wrkspc_..."
```